# Which read method answers which question? (Anthropic Rust SDK, beta organization API)

Several method groups under `client.beta().organization()` in the Anthropic Rust SDK consist only of `GET` calls. Use the questions below to pick one. All of them are beta, and each `list` method resolves to `Page<T>` when awaited.

**Which connectors does the organization have?** Use `connectors().list(ConnectorListParams)`, which calls `GET /v1/organizations/connectors` and returns `Page<BetaConnector>`. If you need one connector, use `connectors().retrieve(ConnectorRetrieveParams)`, which calls `GET /v1/organizations/connectors/{connector_id}` and returns `BetaConnector`. These two are the only methods defined directly on `connectors()`.

**Which role-based access control (RBAC) roles belong to a given connector?** Go one level deeper to `connectors().rbac_roles().list(RbacRoleListParams)`. Its endpoint is `GET /v1/organizations/connectors/{connector_id}/rbac_roles`, and its return type is `Page<BetaConnectorRbacRole>`.

**Who are the requesters on a connector request?** That question belongs to a different group. `connector_requests().requesters().list(RequesterListParams)` calls `GET /v1/organizations/connector_requests/{directory_connector_id}/requesters` and returns `Page<BetaConnectorRequestRequester>`. Its placeholder is `directory_connector_id`, whereas the connector paths use `connector_id`.

**What shares exist for a plugin?** Choose `plugins().shares().list(ShareListParams)`, the only method in the `shares()` group. It calls `GET /v1/organizations/plugins/{plugin_id}/shares` and returns `Page<BetaPluginShare>`.

**What academy enrollments does the organization have?** Choose `academy().enrollments().list(EnrollmentListParams)`, again the only method in its group. It calls `GET /v1/organizations/academy/enrollments`, a path with no ID placeholder, and returns `Page<BetaAcademyEnrollment>`.